A veterinary clinic group wants its agent to update appointment notes in the practice's scheduling service. The agent reaches that service through a Model Context Protocol (MCP) server, which supplies tools for working in another system, and the server demands OAuth tokens. The developer's first idea is a text file of tokens kept next to the agent's configuration.

Claude Managed Agents has a dedicated home for this: vaults, which hold the credentials that MCP servers require. OAuth tokens are stored as an `mcp_oauth` vault credential.

On self-hosted Claude Managed Agents, two conditions apply. The server rejects the credential unless it has an encryption key or a secret manager; the Kubernetes and Docker Compose installs set the key. The token endpoint's exact hostname must also be listed in `mcp.allowed_hostnames`. If it isn't, the access token can't be refreshed, and the agent loses access once the token expires.